**Q: Now that Zoom has MCP, can an AI agent just take over our scheduled backend jobs too?**

The choose-zoom-approach skill in the partner-built Zoom plugin (Anthropic's knowledge-work-plugins repository) steers Claude away from advising that. It does name Zoom MCP as the primary surface, or main Zoom integration option, for AI-agent tool workflows over Zoom data. An agent using tools against Zoom data is what the skill assigns to Zoom MCP.

A guardrail limits that role, though: "Do not replace deterministic backend automation with MCP-only guidance." For deterministic backend automation and scheduled jobs, the skill's decision table names the Zoom REST API as the primary surface. Under this skill, Claude should not tell you to move such jobs onto MCP alone.